The peer comparison has been presented, and the head of a small research desk wants a quick debrief so that next quarter's version goes better. He is unsure what to ask his team. The comps-analysis skill in Anthropic's financial-services repository, which teaches Claude comparable company analysis, poses five review questions under the heading "Continuous Improvement," to be asked after a comp analysis is completed:

1. Did the statistics reveal unexpected insights?
2. Were there any data gaps that limited analysis?
3. Did stakeholders ask for metrics you didn't include?
4. How long did it take vs. how long should it take?
5. What would make this more useful next time?

Together they cover findings, data, audience requests, time spent and future usefulness. The skill's reasoning is that the best comp analyses evolve with each iteration, so the desk head can use the five questions as his agenda.